Lumin's listing on the Claude marketplace names four uses for the plugin, which handles contracts and e-signatures from a Claude chat. According to the listing, it is useful for getting contracts signed faster, for keeping track of agreements that are still waiting on signatures, for reusing standard templates without starting from scratch, and for keeping signed records organized.